While forecasting costs for a tool that turns city council recordings into detailed minutes, an engineer needs a formula for sessions so long that Claude pauses and is continued. Her first draft counts the early pages as output on every call. Her second draft treats them as free after the first call. Neither is correct.

Resumable Messages (beta, header `resumption-2026-10-08`) continues a paused turn through a resuming request, and it counts usage this way. Output is counted toward `output_tokens` once and never a second time. However, the earlier output that the model sees on the resuming request is billed as input for that request.

So the early pages show up once as output and again as input. One case adds output cost: if another model starts refused text again, both models' output is paid for.